A request that downloads an assistant-created file through the Claude API's Compliance API has two headers defined for it, one plain string and one optional string. The request in question is `GET /v1/compliance/apps/chats/generated-files/{claude_gen_file_id}/content`, which fetches a file made via tool use in a Claude chat. The optional string header is `x-api-key`, and the other is `anthropic-version`.